Thinking titles are short streamed lines stating what Claude is working on while it thinks. Through the Messages API, they are in beta on the Claude API, Amazon Bedrock, Claude Platform on AWS, Claude Models on Google Cloud (Anthropic managed), Claude Models on Google Cloud (Google managed), and Microsoft Foundry. On each of these platforms, availability covers all the models that support the feature. Amazon Bedrock's `bedrock-runtime` endpoint is treated separately, with its own model list.